Saving a tool-generated chart to disk starts with finding its encoded bytes in the Claude Messages API response. The first blocks may be `mcp_tool_listing` blocks, so a fixed index won't do; search by `type`, as this Python SDK line does:

```python
results = [b for b in response.content if b.type == "mcp_tool_result"]
```

Within each result's `content`, the MCP connector (beta, `mcp-client-2026-11-21`) places every Model Context Protocol (MCP) tool image it delivers as an `image` block whose `source` carries `type` (`"base64"`), `media_type` (for example `image/png`) and `data`.